**Q: My approval tool's result says "approved," and only my app sends custom tool results in Managed Agents. Can't I treat that result as proof?**

Your app isn't necessarily the only sender. With async tools in Claude Managed Agents (beta, header `managed-agents-2026-04-01`), the agent calls tools from scripts, and a script can send a custom tool's result itself. In any environment, what it needs is a call that can use a credential that the API accepts for `user.custom_tool_result`. In a self-hosted sandbox, any code that can use the worker's credential can do the same. So the result isn't proof of approval. Record approvals from the approver, and check that record in your code that performs the action.